Before recommending an AI supplier, a procurement manager asks whether a company's stated values show up in how it treats the businesses that pay it. One customer's opinion on that question appears on Anthropic's Problem Solvers page, which features founders building on Claude.

Michael Truell, co-founder and CEO of the AI-native coding platform Cursor, said: "One of the things we really appreciated about Anthropic is how committed the company is to principles. It extends to how you serve customers." The remark has two parts. Truell names commitment to principles as something Cursor valued, and he says the commitment carries into customer service. It is his own assessment, published by Anthropic, and it comes from a company that the page says worked with Anthropic for most of a two-year stretch of growth.